"Absent is not zero," a shared guidance file in Anthropic's Small Business plugin, explains where its missing-data defects appear: against real connectors (links to live business tools), not against fixtures (prepared test data). It gives a structural reason: "fixtures are complete by construction, and real data is full of holes." According to the file, a hole in the data reads as good news unless the skill has been told otherwise.